A developer is linking a library's catalogue MCP server to Claude and has the containers defined, but doesn't know what the forwarding service's settings file should hold or where the container looks for it.

For MCP tunnels on Claude Platform (research preview), the Docker Compose install gives the proxy this reference config. Run the command with `TUNNEL_DOMAIN` exported:

```bash
cat > config/mcp-proxy.yaml <<EOF
listen_addr: ":8080"
log_level: info
tunnel_domain: ${TUNNEL_DOMAIN}
tls:
  cert_file: /data/tls.crt
  key_file: /data/tls.key
routes:
  echo: http://hello-mcp:9000
EOF
```

That is the manual-flow version. The programmatic-access version also has `shutdown_timeout: 30s`. The `echo` route targets the sample server, so the developer swaps in the catalogue's address.

The `mcp-proxy` service receives the file and the certificates through two read-only mounts:

```yaml
volumes:
  - ./config/mcp-proxy.yaml:/etc/mcp-gateway/config.yaml:ro
  - ./data:/data:ro
```

The certificate paths in the config begin with `/data` because they are paths inside the container.